Sign-in with a Claude account in Claude Code, Anthropic's agentic coding tool for the terminal, was changed in version 2.1.273. The sign-in step was made to ask for one more thing: it also requests access to the user's claude.ai plugins, in addition to what it was already requesting.